Priya maintains an internal dashboard at a logistics company, and she wants it to show which service accounts belong to one particular workspace in her Claude API organization. The call for this is List Service Account Workspace Members, a GET request on the workspace's `service_accounts` path:

```
GET /v1/organizations/workspaces/{workspace_id}/service_accounts
```

She fills in `{workspace_id}` with the ID of the workspace she is inspecting. Her dashboard currently authenticates with an Admin API key, and that credential will not work here, because this endpoint does not accept Admin API keys. It requires an OAuth access token that carries the `org:admin` scope. Priya can obtain one by running `ant auth login --scope org:admin`, or the token can come from a workload identity federation rule.